**Booz Allen's research on frontier models and the cyber kill chain**

Brad Medairy, President of National Cybersecurity at Booz Allen, cited his company's research in Anthropic's October 6, 2026 article on Claude Mythos and Project Glasswing. "Our research shows that frontier models have the ability to autonomously execute the full cyber kill chain," Medairy said. His conclusion was that organizations must operate continuous cyber security reviews and defenses to keep pace.